## Handling titles, URLs and downloads from a browsed page

A URL with embedded credentials or a `data:` body is passed along intact to the model and to the `confirm` callback, with no redaction. Page titles, file names and downloaded files likewise originate from the page rather than from you, and so do the URLs. None of these should be run, saved as trustworthy data or handed to another system without a check. The rule covers everything a page returns through the Anthropic TypeScript SDK's beta browser toolset, `browser_toolset_20260801`.